The `anthropic_beta_vault` data source of the Anthropic Terraform provider, now in public beta, exposes six read-only attributes for the vault it retrieves: `archived_at`, `created_at`, `display_name`, `id`, `metadata` and `updated_at`. A vault stores credentials for use by agents during sessions. The attributes are read from the data source rather than set in its block.

```hcl
data "anthropic_beta_vault" "example" {
  vault_id = "<vault identifier>"
}

output "vault_name" {
  value = data.anthropic_beta_vault.example.display_name
}
```